Sana maintains the purchasing portal at a Zoom partner. Her buyers want to see what a purchase would change before committing to it, then place it and track it afterward. The Order tag of the Zoom Commerce API has four operations for this, according to the Commerce reference in the partner-built Zoom plugin (GitHub repository anthropics/knowledge-work-plugins). All sit under `https://api.zoom.us/v2`:

```
POST /commerce/order/preview
POST /commerce/order
GET  /commerce/orders
GET  /commerce/orders/{orderReferenceId}
```

`createOrderPreview` previews delta order metrics and subscriptions in an order. `createOrder` creates a subscription order for a Zoom partner. `getAllOrders` gets all orders for a Zoom partner, and `getOrderDetails` gets order details by order reference ID. The two POST paths use the singular `order`, and the two GET paths use `orders`.